In the area of taxes, the Legistry connector lets Claude do three things for a German GmbH or UG. It can fill out the Fragebogen zur steuerlichen Erfassung (tax registration questionnaire), view ELSTER processes (ELSTER-Vorgänge), and prepare messages to the tax office (Finanzamt). The tool list in its Claude marketplace listing includes `create_steuerliche_erfassung`.